In a software team's Slack channel, one engineer has become the unofficial go-between for Claude. Testers, designers and the product manager send him their requests, he asks Claude on their behalf, and he relays the replies. When he is on holiday, the requests pile up.

With Claude Tag, the Slack integration for Team and Enterprise plans, no go-between is needed. Anyone in a channel can tag `@Claude` into a thread and assign it a task. A tester discussing a bug opens the thread, tags `@Claude`, and describes what she wants done. The product manager does the same in a thread about release notes.

Each of them is addressing the same `@Claude`, which runs as the organization's shared identity. The access it has is configured by admins, while the tagging and assigning are open to every person in the channel.